**Updating session tools during a pause**

The tool set of a session on a self-hosted Claude Managed Agents server is the one it started with, and editing the agent's tools leaves existing sessions unchanged. After such an edit on a paused agent, there are two options for each existing session. You can update the session's tools while the agent's `status.type` is `paused`, or you can archive the session. Archiving can't be reversed and can cost the session its `/workspace`.